Edit, run, read the output, edit again: participants in the Chief of Staff Agent breakout of anthropics/agent-sdk-workshop repeat this cycle, with a fresh run following every change they make. Of the two things that `config.py` offers for tinkering, one is the selection of tools and sub-agents. The other is the thing being edited in this cycle, and the workshop credits it with most of the agent's improvement: the system prompt.